**Don't split a Claude Desktop configuration between user and machine**

Both macOS and Windows give Claude Desktop two managed places to read from, one for the whole computer and one for a user. An administrator pushing an exported configuration through MDM shouldn't spread a device's settings across the two. Keep every key together in one of them, and prefer the one that covers the whole computer: the machine location, which is the machine profile on macOS and machine policy (`HKLM`) on Windows.